# Briefing: The plugin-settings Skill

**What it is.** The plugin-settings skill, at version 0.1.0, belongs to plugin-dev, a toolkit for developing Claude Code plugins. The toolkit lives in Anthropic's GitHub repository anthropics/claude-plugins-official and provides seven skills. The other six are hook-development, mcp-integration, plugin-structure, command-development, agent-development and skill-development.

**What it documents.** Its subject is one convention: keeping a plugin's configuration in `.claude/plugin-name.local.md`, a file that combines YAML frontmatter for structured values with markdown content.

**When it applies.** The skill's own description says it should be used when a user wants to make plugin behavior configurable, or when the user asks about any of these phrases:

- "plugin settings"
- "store plugin configuration"
- "user-configurable plugin"
- ".local.md files"
- "plugin state files"
- "read YAML frontmatter"
- "per-project plugin settings"

**Who owns the file.** The user manages it. The skill says that the file stays out of git and should appear in `.gitignore`.

**One use of it.** The first common pattern in the skill is named "Temporarily Active Hooks." A hook script stops early when its settings file is missing or when the `enabled` flag holds anything other than `true`:

```bash
#!/bin/bash
STATE_FILE=".claude/security-scan.local.md"

if [[ ! -f "$STATE_FILE" ]]; then
  exit 0
fi

FRONTMATTER=$(sed -n '/^---$/,/^---$/{ /^---$/d; p; }' "$STATE_FILE")
ENABLED=$(echo "$FRONTMATTER" | grep '^enabled:' | sed 's/enabled: *//')

if [[ "$ENABLED" != "true" ]]; then
  exit 0  # Disabled
fi
```

The stated use case is enabling or disabling hooks without editing `hooks.json`, a change that requires a restart.